# Worked example: rolling Windows devices back to Claude Desktop's built-in SSH client

An IT team serves Claude Desktop configuration to Windows, macOS and Linux devices from a bootstrap server. Its Windows devices run SSH remote sessions through an OpenSSH client at a path under `%LOCALAPPDATA%\`, given in `sshClientPath`. The team decides to return those devices to the built-in client.

**Setting the values.** The team changes `sshTransport` to `builtin`. It also removes `sshClientPath`, since a path that starts with `%LOCALAPPDATA%\` causes SSH connections to fail once `builtin` is set.

**Limiting the scope.** Bootstrap values reach every device that the server serves. Sent to all devices, `builtin` would switch the macOS and Linux machines to the built-in client too, just as a Windows path in `sshClientPath` would make their SSH connections fail. The server returns the new value to Windows devices alone.

**Waiting for it to apply.** `builtin` is the only server-delivered value that an open app picks up, and it does so once two configuration checks in a row have returned it. A different value could have waited until the app was reopened and had downloaded the configuration.

**Handling a user in a hurry.** One user's host has been connected for a long time, and a connected host keeps its client until the connection drops, possibly days later. Quitting and reopening Claude Desktop applies the change immediately. The user first lets the current turn finish, because a reopened app can fail to rejoin the engine, which cuts short a turn still running on the host.

**Noting what remains.** The rollback erases nothing from the OpenSSH period. Saved passwords, new `known_hosts` entries and tightened access lists on key files are all still in place.